# The life of a streamed request in the Claude API Rust SDK

A streamed call to Claude from Rust passes through three stages: opening, reading and finishing. It can also end early with an error. The listing shows the whole path, given a `client` and request `params`.

```rust
use std::io::Write;

let mut stream = client.messages().create_stream(params).accumulate().await?;
while let Some(event) = stream.try_next().await? {
    if let Some(text) = event.text_delta() {
        print!("{text}");
        std::io::stdout().flush()?;
    }
}
let message = stream.final_message().await?;
println!("\n{} output tokens", message.usage.output_tokens);
```

**Opening.** One expression creates the stream, turns on accumulation of the final message and awaits the result, which is stored in a mutable binding.

**Reading.** Every pass of the `while let` awaits `try_next()`. An event arrives as `Some(event)`, and the loop stops matching when the stream has no more to give. Inside the body, `text_delta()` yields a piece of text when the event carries one. The program prints that piece and flushes standard output so that it appears at once; `flush()` is the reason for importing `std::io::Write`.

**Finishing.** Consuming all the events does not use up the result. Because the stream was accumulating, `final_message()` can be awaited after the loop, and the message it returns reports its output token count in `message.usage.output_tokens`.

**Ending early.** The `?` after `try_next().await` propagates errors out of the loop. When the API reports an error in the middle of the stream, it takes the form `anthropic::StreamError::Event`. A started stream gets no retry from the SDK, so the text printed up to that point may be only part of an answer.